Some ways of cutting Claude API spend change what a request carries, by editing the conversation history, the `system` prompt, or the `tools` definitions. Any cost-optimization plan containing one of these three kinds of edit has a mandatory reference to check: Anthropic's Preserved thinking documentation. The client-side prune recipes in Anthropic's cost guide and cost cookbook don't account for preserved thinking, so they are no substitute for that page.